**Why a host's environment variable mask has no effect in Claude Code**

Suppose an application that embeds Claude Code tries to mask an environment variable in the sandbox and the mask doesn't apply. Settings from the launching application are parent settings, and Claude Code strips down the credential entries they contain. It doesn't forward `envVars` entries set to `mode: mask`, which leaves `deny` as the one restriction this channel can express for those entries. The `deny` entries do go through, reduced to the mode plus their `path` or `name`. These rules govern the parent-supplied `sandbox.credentials` setting.